**`sources.model.slack_parent_channel` and `sources.reply_mode.slack_parent_channel`**

`slack_parent_channel`, found under both `sources.model` and `sources.reply_mode`, is a settings level in the Anthropic Terraform provider's `anthropic_beta_claude_tag_slack_channel` data source, which reads a Slack channel set up for Claude Tag. It contains one read-only string called `slack_channel_id`. The `slack_channel` level uses the same attribute name, but under `slack_parent_channel` the value is the parent channel's identifier, starting with `slch_`.

```
sources.model.slack_parent_channel.slack_channel_id        # parent, "slch_..."
sources.reply_mode.slack_parent_channel.slack_channel_id   # parent, "slch_..."
```